On Monday morning an organization owner finds that the audit feed job fails with 400 errors, using a key that worked on Friday, and no replacement key can be created. A likely explanation is the **Compliance API** setting on the tenant Config page in Claude for Government, which a tenant administrator can turn off. While it is off, every call to `/gateway-api/v1/compliance/activities` returns a 400 error, including calls with keys that were valid before the change, and nobody can create a key for this API in the organization or tenant admin portal.

The owner should ask the tenant administrator about the setting. Listing and revoking existing keys remains available in either portal while it is off, so a key that has been exposed can still be revoked.